**Don't stop the old stack to prepare the new one**

Unpacking a new self-hosted Claude Managed Agents release and giving it your settings happens while the old Docker Compose stack is up. Change into the directory with the old `docker-compose.yml`. Have two values ready: the full path of the permanent directory where the archive sits, and the archive's name without its `.tar.gz` ending. Hold off on editing new files until every error is resolved. Those values replace `<directory>` and `<archive>` here:

```bash
releases="<directory>"
tar -xzf "$releases/<archive>.tar.gz" -C "$releases" &&
sh "$releases/<archive>/compose/keep-names.sh" && cp .env compose.config.yaml "$releases/<archive>/compose/"
```